**Q: A partner company sent us transcripts from their Claude Fable 5.2 app, thinking blocks included. If we continue those chats under our own account, is the reasoning kept?**

Only if your account is linked to the one that generated them. The API drops Claude Fable 5.2 `thinking` blocks that came from another account, so a transcript replayed through an unrelated account runs without the reasoning stored in those blocks.

To keep the blocks, send each stored conversation through the account that originally produced it, or through an account linked to that one. If your archive mixes conversations from several accounts, apply this rule conversation by conversation, and pass the `thinking` blocks back unchanged when you replay them.